Diego builds monitoring dashboards for an online retailer. He wants an alert whenever a developer's Linux environment on Windows drops part of the company's Claude Desktop policy, but his filter on `desktop_local_policy_check_failed` is not catching those cases.

He is watching the wrong event name. That event covers sessions where Claude Desktop starts Claude Code directly on the device. A Code session in WSL (Windows Subsystem for Linux) has its own check, available in Claude Desktop 18.19841.0 or later. When Claude Code in WSL answers that it doesn't apply the Claude Desktop policy values and a limit from the policy is missing, the organization's collector receives `desktop_ssh_policy_check_failed` with `backend_kind` set to `wsl`. The collector is the destination configured with `otlpEndpoint`. Diego should alert on `desktop_ssh_policy_check_failed` and filter for `backend_kind` equal to `wsl`, even though the event name mentions SSH.